The canva-creator skill is one of the skills in Anthropic's small-business plugin, which is published in the GitHub repository `anthropics/knowledge-work-plugins`. Among its files is a reference document at `small-business/skills/canva-creator/reference/gotchas.md`. That document opens with the line "Common failure modes for the canva-creator skill." Its entries name a mistake, explain why it matters, and set a bad example against a good one.